**Q: Are Claude Code subagents only for programming chores? I mostly do SQL and BigQuery work and wondered if there's a template for that.**

There is. Anthropic's example `data-scientist` subagent is domain-specific and covers SQL queries, BigQuery operations, and data insights. Here is its frontmatter:

```yaml
name: data-scientist
description: Data analysis expert for SQL queries, BigQuery operations, and data insights. Use proactively for data analysis tasks and queries.
tools: Bash, Read, Write
model: sonnet
```

The definition grants three tools and sets `model: sonnet` explicitly for more capable analysis. Its instructions tell it to write efficient SQL queries, use the BigQuery command line tools (`bq`) when appropriate, summarize results, and document its assumptions. Use it as a starting point, or have Claude generate a customized version.